**`/add-dir` and workflow scripts outside the working directory**

`/add-dir` is one of two ways to let Claude Code run a dynamic workflow script stored outside your working directory; a Read allow rule is the other. A dynamic workflow is a JavaScript script that orchestrates subagents, and Claude can launch one from a file only when the session already has permission to read that file. Add the script's directory with `/add-dir`, or cover it with a Read allow rule, before asking Claude to start the workflow.